Unexpected Claude API costs and unfair sharing of resources are prevented with spend and rate limits, and inappropriate access is caught by periodic membership reviews. A name like "Dev - Internal Tools" or "Production - Customer Chatbot" tells people what a group of resources is for. Consumption is watched through the Usage and Cost Analytics API. Together with thinking through billing, access control and usage tracking needs before anything is created, these habits make up the best practices for workspaces on Claude Platform.